**Design note: why request keys in MCP tasks are never reused**

In the Model Context Protocol (MCP) Tasks Extension, proposed as SEP-2663 on 2026-04-27, a server collects input for a running task through two keyed fields. It publishes `inputRequests` on the task, and the client replies by calling `tasks/update` with a `taskId` string and `inputResponses`, shaped per Multi Round-Trip Requests. A key is an arbitrary identifier that matches a response to its request, and each key the client sends MUST match a request that is currently outstanding. SEP-2663 is Final and historical; the current MCP specification governs.

**The rule.** Every key MUST be unique for the whole life of one task. A server MUST NOT assign a key to a later request once a response for it has been delivered, and MUST NOT let one key stand for two different requests.

**What the client gains.** Consecutive polls can show the same outstanding entry. Each entry is a real request, which the client MUST treat as it would the standalone version: an elicitation keeps the trust model and user-facing behavior of a direct `elicitation/create`. Clients therefore SHOULD deduplicate keys across polls so that nothing is presented to the user or model twice, and SHOULD remember keys so that nothing is answered twice. With unique keys, that comparison is unambiguous, and a response always refers to the request the client had in mind.

**What the server gains.** Stray answers can be dropped. A server SHOULD ignore a response whose key is not outstanding, whether the key was never issued, was already answered, or belongs to a superseded request. It MAY also accept a partial reply that covers a strict subset of the outstanding keys.